To see metadata for many projects at once through the Claude Compliance API, ordered from the earliest created to the most recent, call List projects. The sort key is `created_at`, and the direction is time ascending. Filtering is available on this listing. Its route is also the base path that the other projects endpoints extend:

```
GET /v1/compliance/apps/projects
```